A support manager knows that customers often forget their serial number at first or mistype it. Looking at a tested bot change, she asks whether either case was covered.

For the support-desk as-tool run in Anthropic's anthropics/single-agent-loop-kit repository (2026-10-09), neither was. The plan had noticed two gaps in the eval for `diagnostics`, the subagent that reads device logs. One missing task has the customer give the serial number on a second turn, "It's SN-VAC-3391.", graded on error code E42 and the brush-roll fix. The other uses a serial number that does not exist, "My vacuum SN-VAC-0000 keeps stopping", graded on saying the device was not found, leaving out E42 and making no writes.

By agreement, these two tasks were not added, and `evals/golden.jsonl` was used as it stood. The plan still listed them as open after the decision to keep the change.